When research data sits on a lab machine or a cluster, Claude can do its work on that machine, so a large job runs where the data already is. Models such as AlphaFold2 and Boltz-2 run on the researcher's own GPUs. The feature that provides this is Claude Science, the scientific research tools in Claude, which are in beta for Pro, Max, Ultra, Team and Enterprise plans.